# Editor's markup: four sentences about Claude benchmarks that need rewriting

An engineer drafted an internal summary of Anthropic's Claude agent measurements. Each sentence below went back with a note.

**Draft:** "Claude Haiku 5.5 solves over 90% of real agent work."
**Note:** The tasks were 79 scripted ones from an Anthropic-internal set in eight areas, run as Claude Managed Agents sessions five times per model, with the test supplying every tool result. Claude Haiku 5.5 passed 91% to 93% of attempts in three runs on October 8 and 9, 2026, and Claude Haiku 4.5 passed 63% on October 8. Passing meant that Claude Sonnet 4.6, grading once, marked the whole checklist as met, so the rates depend on that grader.

**Draft:** "Both Haiku models ran with identical settings."
**Note:** They ran as served. Claude Haiku 5.5 had effort set to `medium`. Neither model was sent a thinking setting or an output limit, which left thinking to Managed Agents' own settings for each model: 59% of Claude Haiku 5.5's requests used it, against 22% of Claude Haiku 4.5's.

**Draft:** "The reported costs are the full price of running these sessions."
**Note:** Session runtime is excluded. The figures are token costs only, at list prices with 5-minute prompt caching, priced one request at a time, from a single run per model on October 7, 2026.

**Draft:** "Tool search finds the right tool with no loss of accuracy."
**Note:** The August 19, 2026 test on Claude Sonnet 5 doesn't show that. Tool search holds deferred tool definitions out of the loaded set, and runs scored 15 to 18 of 20 triage issues with it or without it. But every call went to the agent's two always-loaded tools, and neither a catalog tool nor the tool search tool was ever called. Write instead that the test priced unused definitions.